**Q: We rotated our API key. Where's the edit button for the header on our existing Claude custom connector? I figured I'd update it in place.**

You can't update it in place. Once a custom connector has been added to Claude, its authentication settings are fixed, and that covers both OAuth credentials and request headers. To change them, remove the connector and add it again with the new details. The same procedure applies when the connector's URL changes. Members who signed in then need to reconnect, so let them know beforehand. On Free, Pro, Max, and Ultra plans you remove it from your connectors page; on Team and Enterprise plans an Owner removes it in **Organization settings > Connectors**, which affects everyone in the organization.